A new Model Context Protocol (MCP) server in TypeScript should be built on `@modelcontextprotocol/server`, which is v2 of the TypeScript SDK and its current stable release. The other major version, v1, ships as `@modelcontextprotocol/sdk` and gets nothing beyond bug and security fixes, so it is reserved for projects whose `package.json` lists that dependency already. The choice between the two is made before any code is written. This rule is set out in the mcp-builder skill in Anthropic's anthropics/skills repository.